Reachability requirements for an Inference hooks endpoint (Claude Enterprise only) describe where the AI security server, your HTTPS verdict service, has to live. The URL uses `https://` on port 443. The host is publicly routable and has an IPv4 address. Its certificate validates against the public CA trust store. When the host also has IPv6 addresses, Anthropic still connects through the IPv4 one.